**Isolating tool calls from the cloud metadata server**

Tool calls should execute somewhere with no path to the cloud metadata server and no access to the worker's cloud credentials. The aim is to stop a script from granting the confirmation that its own call is waiting for. This guidance applies to self-hosted workers in the Claude Managed Agents beta (header `managed-agents-2026-04-01`) when async tools are in use, meaning that the agent's scripts make the tool calls. The credentials at issue are the worker's AWS credentials or its Google Cloud credentials, either of which lets a script confirm a call it made.